`~/.claude/todos/`, `~/.claude/statsig/`, `~/.claude/logs/`, and `~/.claude/image-cache/` are legacy directories in Claude Code's home configuration folder, `~/.claude/`. Current versions of Claude Code do not write to any of the four. If you find them while clearing local data by hand, you can delete them and lose nothing.